`{"type": "web_search_20260209", "name": "web_search"}` is a complete tool definition for web search, a server tool that Anthropic runs, in the Claude Messages API. It has two keys only and carries neither a `description` nor an `input_schema`. This minimal Anthropic Python SDK request pairs it with the model `claude-opus-5-6` and a `max_tokens` of 4096:

```python
client = anthropic.Anthropic()
response = client.messages.create(
    model="claude-opus-5-6",
    max_tokens=4096,
    tools=[{"type": "web_search_20260209", "name": "web_search"}],
    messages=[{"role": "user", "content": "What is the latest on the Mars rover?"}],
)
print(response.content)
```